**Questions about the measured effects of two optional advisor prompts**

The advisor tool is a beta feature on the Claude API, Claude Platform on AWS and Claude Models on Google Cloud (Anthropic managed). It lets an executor model ask a stronger advisor model for guidance. Anthropic tested two optional system prompt blocks that push executors to ask more often.

*How much did the Haiku coding block help?*
A close variant, aimed at Claude Haiku 4.5's conservative calling, raised Haiku pass rates on an internal coding benchmark by roughly 7.5 percentage points over the tool's built-in default. The block's Hard rule (consult before the first state-changing call) gained its exemption for read-only commands after that measurement.

*Did it hurt anywhere?*
Yes. On an internal browse-comprehension benchmark (n = 1,266), a close variant lost roughly 4 percentage points of accuracy against the built-in default.

*Who should use it?*
Haiku executors whose work is predominantly coding or write tasks. It replaces the standard suggested timing and advice blocks. When coding is mixed with substantial lookup or retrieval, keep the standard blocks, or make the swap depend on a workload-type signal that you already compute.

*What happened with the Opus checkpoint block?*
A close variant, also measured before the read-only exemption was added, lifted pass rates on under-calling tasks by roughly 7 to 10 percentage points. It also made Opus over-call on tasks whose first action needs no planning. On a mixed workload the net effect was roughly flat. Anthropic reports this for Opus executors as a group rather than for one version.

*Should every Opus agent get it anyway?*
No. Opus executors typically consult at an appropriate rate with no extra prompting. Add the checkpoint only after seeing Opus skip the advisor on tasks where a consult would have helped.